**Q: If Enterprise Frontier Safeguards goes out to my customers, who accepts the terms? I guessed it was strictly between each customer and Anthropic.**

Your organization accepts the terms. Enterprise Frontier Safeguards (EFS) is something that an organization using Claude can offer to its own end customers, the customers who use Claude through its product or platform. To do so, you accept the EFS terms and offer EFS to those end customers. This is one of the paths in Anthropic's guidance on Claude API user profiles, the feature that lets Anthropic tell each end customer's traffic apart, and the guidance for it is titled "Offer Enterprise Frontier Safeguards to your customers."